`EnvironmentWorker` leaves signal handling to the program that hosts it. This SDK worker for Claude Managed Agents (beta) self-hosted sandboxes registers no handlers for SIGTERM or SIGINT, so the right place to cancel it depends on how it is deployed. As a standalone process, it should be canceled from a signal handler that you write. Embedded in a webhook server, it should be canceled from that server's own shutdown hook, and it must not take over the server's signals.